`onUserVideoStatusChanged` and `onUserShareStatusChanged` are the two Zoom Video SDK callbacks on Windows that set the timing of subscriptions, the first for video and the second for screen share. For video, the key object is `IZoomVideoSDKUser*`, and access goes through `user->GetVideoCanvas()`. For screen share, the key object is the `IZoomVideoSDKShareAction*` that the callback supplies, and the share is accessed through it. The Zoom plugin's Windows guide sets these side by side in a comparison table.